A platform engineer supports a team that runs Claude Code through Amazon Bedrock. After an upgrade, a colleague asks whether model names still need a special ending to get the largest context window, and another asks how to go back to the smaller window.

Claude Code 2.1.287 changed the default. Opus 4.7+ and Fable use a 1M context window by default on Bedrock, Vertex, Foundry and the Claude apps gateway. The `[1m]` suffix is no longer needed for these models on those platforms, so the first colleague can leave it off. The second colleague can keep the 200K window by setting an environment variable:

```
CLAUDE_CODE_DISABLE_1M_CONTEXT=1
```

The change names Opus 4.7+ and Fable specifically, and it names those four platforms.